Access to the self-hosted Claude Managed Agents download is requested through your Anthropic account team. A second route applies to members of a Claude Console organization that already has access: sign in to the Claude Console at https://platform.claude.com and switch to that organization. With access in place, you can go on to start a server and run a first session. Prior use of the hosted Managed Agents service is not required.